**Session budgets for agents with dynamic workflows**

The session budget is how clients limit the cost of dynamic workflow runs (beta) in self-hosted Claude Managed Agents, where an agent-written script starts many agents in the background. Have clients set one on every session whose agent has workflows. Its amount is in cents, so "500" means $5. Reaching the budget doesn't halt spending instantly: each running agent finishes its current model request, so a run can spend several times a small budget.